Inference hooks leave one step of a tool-using flow uninspected today: Claude's response back to the application. In a Cowork request where Claude uses an O365 MCP connector, a Claude Enterprise organization's AI security server is asked for an allow or deny verdict when the prompt arrives, when Claude calls the tool, and when the tool result returns. The flow pauses for the verdict at each of these points. The tool call is hooked only if **Validate tool calls** is on.